**`reconnect_base_delay_ms` and `reconnectionAttempt`**

`reconnect_base_delay_ms` is the config value that the Zoom plugin's RTMS (Real-Time Media Streams) bot example uses as the base of its exponential backoff. In the `ResilientRTMSConnection` class, from Anthropic's knowledge-work-plugins repository, the wait before each reconnect is that base multiplied by 2 raised to `reconnectionAttempt - 1`, and the code comment lists 2s, 4s, 8s. After a reconnect succeeds, `reconnectionAttempt` is reset to 0.

```javascript
// Exponential backoff: 2s, 4s, 8s...
const delay = this.config.reconnect_base_delay_ms 
              * Math.pow(2, this.reconnectionAttempt - 1);
```